**AI adoption as organizational change**

A firm that adopts AI changes more than its software. Anthropic makes this claim about investment and trading firms in its guide "The AI investment firm", which draws on Anthropic's work with buy-side firms to set out best practices for AI adoption and the work Claude takes on for each team.

The guide starts from a division of labor. Some investment work is routine and takes a lot of time, such as reconciling positions and cash or updating models after earnings. When Claude handles the first pass on tasks of that kind, the guide argues, people can put more of their hours into the decisions that determine returns and into executing them.

Reaching that arrangement, in the guide's words, "is a people and process change as much as a technology change." The change shows up in two places. Existing employees can take on work that they used to delegate, as well as work they never had time for. The firm also creates positions it previously had no need for. The guide gives examples: embedded AI engineers, who work alongside the investment teams and build agents for tasks that analysts want to hand off, and owners who are responsible for the skills Claude follows and the evals that test its work.